**Trying to picture what's left behind after a request. Under zero data retention, I send Claude a prompt plus a tool marked strict, and I get a tool call back. Which of those pieces gets cached?**

Just one piece: the JSON schema. With zero data retention (ZDR), a strict tool use request (one where a tool has `strict: true`, so its inputs follow your schema) leaves only the schema in cache, for up to 24 hours since it was last used.

Take a `search_flights` tool. Its `input_schema`, with fields like `destination` and `departure_date`, is cached. The user's message asking for flights to Tokyo is not stored, and neither is Claude's output. ZDR eligibility for this feature is qualified, and restrictions apply to Covered Models.